**Q: Before I offer a custom background image in my Zoom web embed, can I check whether virtual backgrounds are supported at all?**

You can. `ZoomMtg.isSupportVirtualBackground` in the Zoom Meeting SDK Web Client View takes a `success` callback, and the answer is at `data.result.isSupport`. A background is then set by passing an `imageUrl` to `ZoomMtg.setVirtualBackground`, and `ZoomMtg.getVirtualBackgroundStatus` reads its status. The Client View skill in the Zoom plugin for Claude also lists `ZoomMtg.lockVirtualBackground`, with which a host locks the virtual background.

```javascript
ZoomMtg.isSupportVirtualBackground({
  success: (data) => console.log(data.result.isSupport)
});
ZoomMtg.setVirtualBackground({ imageUrl: '...' });
ZoomMtg.getVirtualBackgroundStatus({
  success: (data) => console.log(data)
});
ZoomMtg.lockVirtualBackground({ lock: true }); // host
```